**How to keep each customer on a single line of a usage report**

Suppose a back end needs exactly one line per customer, for example to fill a summary screen in an app that uses Linked billing, a Beta Service under Claude Platform OAuth. Adding a second grouping dimension or a time bucket departs from the request that yields this shape. Drop `time_bucket_width`, and make `user_profile_id`, the ID of the customer's user profile, the sole grouping. Send that request with an Admin API credential to the Usage and Cost Analytics API, choosing either its usage endpoint or its cost endpoint.